Custom connectors in Claude have a network requirement: the remote MCP (Model Context Protocol) server must be reachable over the public internet from Anthropic's IP ranges. The exception is an organization that connects the server through an MCP tunnel. With no tunnel in place, a server won't connect if it is hosted on a private corporate network, sits behind a VPN, or is blocked by a firewall. Being able to reach it from your own machine doesn't change that.